The possible 400 error for the `thinking-display-titles-2026-12-01` header on `bedrock-runtime`, an Amazon Bedrock endpoint, is tied to Claude 4.6 and earlier models, so no Fable or Mythos model listed there has that caveat. Three Fable versions (5, 5.1, 5.2) and two Mythos versions (5.1, 5.2) appear; Claude Mythos 5 and Claude Mythos Preview are not on that endpoint's list. What the listed models gain is thinking titles, the Messages API beta for streaming status lines during reasoning.